**Being cut off by Claude before finishing a thought**

Background noise can sometimes trigger a false interruption while someone is talking with Claude, so a quieter place is one remedy if it is available. Shorter pauses between thoughts are another. A speaker who wants direct control over listening can hold a button while talking and release it at the end, an option named push-to-talk mode. All three remedies address repeated interruptions in Claude voice mode, the beta feature for spoken conversations on mobile, desktop, and web.